**Right now I detect refusals by searching Claude's reply for phrases like "I can't help". Is there a proper signal in the PHP SDK?**

Check the stop reason on the message. The Claude API marks a refusal with the stop reason `refusal`, which the Anthropic PHP SDK exposes as `$message->stopReason`. When it has that value, the response also includes structured details in `$message->stopDetails`, with a `category` and an `explanation`. Confirm that `stopDetails` isn't null before reading from it, and remember that `category` itself may be null:

```php
if ($message->stopReason === 'refusal' && $message->stopDetails !== null) {
    echo "Category: " . $message->stopDetails->category . "\n";
    echo "Explanation: " . $message->stopDetails->explanation . "\n";
}
```